**`so organization-managed PreModelSwitch hooks could not be checked` (Claude Code before v2.1.323)**

The phrase `so organization-managed PreModelSwitch hooks could not be checked` comes from Claude Code versions before v2.1.323. Those versions refuse a model switch when they can't tell which PreModelSwitch hooks, the hooks that approve model changes, your managed plugins deliver. The text ahead of the phrase names what failed. Updating Claude Code stops the refusal. Getting a failed plugin's hooks to run takes a further step: fix the plugin or ask your admin. For details, start `claude --debug` in your shell, switch models, and read the debug log.